A portfolio manager at a small fund wants to estimate what a company's shares are worth based on the cash the business is expected to generate in future years. Collecting the numbers from regulatory filings and broker research is the part she has no time for.

The method she has in mind is a DCF, short for Discounted Cash Flow, and the `dcf-model` component of the Pitch Agent plugin on the Claude marketplace creates such models for equity valuation. According to the plugin's listing, it retrieves financial data from two kinds of material, SEC filings and analyst reports. It then builds cash flow projections together with a WACC calculation; WACC is the weighted average cost of capital. The listed functions thus cover both the data gathering that she wants to hand off and the construction of the model.